**Anthropic's former Contact Sales process**

The Contact Sales form was the entry point of Anthropic's inbound process before the company built its buying agent. According to Carl Johnson, a sales development leader at Anthropic, a buyer filled out the form, a business development rep (BDR) qualified the lead, and an account executive took it over. Inbound requests ran to tens of thousands every month, and the BDR team couldn't keep up. Prospects sometimes waited multiple days to hear back on simple questions that the documentation already answered, such as what a plan costs, whether there is a seat minimum, or whether Anthropic can meet HIPAA's contract requirements.